A developer building a travel-booking assistant writes every Claude API resource as Markdown with a paragraph of explanation below the frontmatter. `ant apply` accepts the agent and the environment, then refuses the vault file.

The cause is the paragraph. In a Markdown file, `ant apply` puts the prose into the resource kind's text field, and a vault has no such field. A vault Markdown file with prose is therefore rejected.

The standard form is a YAML file in `vaults/`. It allows just two fields: `display_name`, and optionally `metadata`. A minimal `vaults/booking.yaml` is one line:

```yaml
display_name: Booking assistant
```

The CLI version matters too. `ant apply` itself works from `ant` CLI 1.30.0, while vault files need version 1.34.0 or later, so an older installation has to be updated first.